**`anthropics/claude-code-action` for untrusted input**

`anthropics/claude-code-action` is the supported path for GitHub workflows that process untrusted input, such as issues, fork pull requests and external comments. It provides actor permission checks, and in pull request contexts it restores project configuration from the base ref. The README of the Claude Code Base Action (`anthropics/claude-code-base-action`), which enforces no trust boundaries itself, tells users to choose it instead of the base action in those scenarios.